The type-checking step in a payroll tool's build pipeline flags lines that passed last week. The tool is written in Ruby, talks to Claude Managed Agents (beta), and was just moved to Ruby SDK v2 for Claude API version `2026-10-21`.

Version 2 removed the enum modules of required one-value fields, and their Sorbet aliases `Type::OrSymbol` and `Type::TaggedSymbol` went with them. Those fields are typed `Symbol` now. `OrSymbol` used to admit a `String` too, which is why `.new(type: "text")` fails the check today. Either of these forms fixes it:

```ruby
Anthropic::Beta::Sessions::BetaManagedAgentsTextBlock.new(text: "Hello Claude!")
Anthropic::Beta::Sessions::BetaManagedAgentsTextBlock.new(type: :text, text: "Hello Claude!")
```

Projects that write RBS signatures face a parallel edit. Each affected class has lost its `type_` alias, and the field's type is the literal itself, such as `:text`.